**`url` source type for Claude image blocks**

The `url` source type makes an `image` content block point to a picture hosted online, replacing the `base64` type that embeds encoded data in the request body. Claude then reads the image from that address. It works as long as an organization admin has left **Allow images and PDFs by URL** on in the Claude Console. Amazon Bedrock and Claude Models on Google Cloud (Google managed) accept only base64-encoded sources, so `url` is unavailable there.